**"Not set" / "Allow none" and `sshTransport` fallback (Claude Desktop v2.37337.1, 3P)**

The Setup window for third-party (3P) deployments of Claude Desktop gained a "Not set" or "Allow none" choice in v2.37337.1 (2026-10-13). It appeared on empty `coworkEgressAllowedHosts` and `sshHostAllowlist` (beta) lists, and "Allow none" saved and exported an empty list. That release also changed `sshTransport` (beta) on every platform: a value that could not be read, such as a misspelling, counted as `builtin` instead of the default engine.